`max_workflow_runs_error` is what Claude Managed Agents (beta) reports when an agent tries to start a dynamic workflow run while the number of open runs is already at its limit, which is 10 by default. A dynamic workflow run handles work with many pieces across session threads. The refusal reaches the client as a `workflow_run.error` event containing these fields:

```json
{"workflow_run_id": null, "error": {"type": "max_workflow_runs_error", "message": "..."}}
```

The run ID is `null` since the server created nothing for that start.